Where do batch calls live in the Claude SDK for C#? They are nested one level beneath the messages member of the client. After constructing the client with `AnthropicClient client = new();`, an application submits a message batch, checks on it and reads its output through the same path, `client.Messages.Batches`. That path is the C# SDK's access point for the Message Batches API.

```csharp
AnthropicClient client = new();

// batch is a message batch created earlier
batch = await client.Messages.Batches.Retrieve(batch.ID);
```